**Q: Where's the button for getting the Claude Desktop settings template for my device management tool?**

It sits behind Developer Mode. From the macOS menu bar, or the application menu ☰ in the top-left of the sign-in screen on Windows and Linux, choose **Help → Troubleshooting → Enable Developer Mode**. Next, select **Developer → Export Configuration Template…**. The window opens with every checkbox already selected, so clear the ones you don't need, export, and pick where to save the file. The result is a configuration template: a list of the settings that your management tool can set for Claude Desktop, with no values in it.